**Q: So if two users of my Zoom Video SDK app join with the same topic string, they land in the same session?**

Correct. In the Zoom Video SDK the topic is the session ID, as the `build-zoom-video-sdk-app` skill in the partner-built Zoom plugin (anthropics/knowledge-work-plugins) explains. Any participants who call `client.join(topic, signature, userName)` with an identical `topic` join one shared session, and any string can serve as the topic. The `signature` argument is the JWT that authorizes the join. In this example the first call creates the session on the fly, and the second user enters it by using the same topic:

```javascript
await client.join('my-custom-session-123', signature, 'User Name');

await client.join('my-custom-session-123', signature, 'Another User');
```